The edited-turns test checks whether code that builds its own `messages` array changes earlier content between requests. For a move to Claude Mythos 5.2, run it against `claude-mythos-5-2`: send the `thinking-binding-controls-2026-08-01` beta header with `prefix_mismatch_behavior: "drop_block"` and log `input_transformations`. Fix each `prefix_binding_mismatch` entry that shows up. From then on, keep the history append-only, adding new turns without altering old ones, which has the added effect of keeping the prompt cache warm.